**How to add a workflow that calls Claude to the anthropics/claude-code repository**

These steps follow the CLAUDE.md file of the anthropics/claude-code GitHub repository, which guides coding agents working in it.

1. **Pick the firewall runner.** Give the job the GitHub-hosted runner that filters its outbound network traffic, and do not switch it to a different runner later.

   ```yaml
   runs-on: ubuntu-24.04-firewall
   ```

2. **Pass auto permission mode.** Each step that runs the Claude Code action needs `--permission-mode auto` in its `claude_args`. The rule applies to a step with `uses: anthropics/claude-code-action` and equally to a local action with a `claude_args` input.

3. **Limit the tools.** Allow only the tools that the job needs. Where a step already has a `--disallowedTools` list, leave it in place.

4. **Choose a recent enough model.** Use `claude-opus-4-6` or a newer model. On an older one, Claude Code falls back to its default permission mode instead of auto mode.

5. **Restrict permissions and logs.** Keep the workflow's `permissions:` block minimal, and never print tokens or environment variables in workflow logs.

6. **Expect the automated check.** The workflow `.github/workflows/workflow-hardening.yml` fails when a job that runs the Claude Code action or mentions `ANTHROPIC_FEDERATION_RULE_ID` breaks the firewall runner rule or the auto mode rule. It also fails when the network allow list, the list of hosts that such jobs may reach, is missing, is empty, is not `mode: enforce`, or names a host with `*`.

7. **Review the workflow by hand too.** A job that calls Claude in some other way is invisible to that check, so a new workflow needs a manual check as well.